Once the command that starts an Enterprise Frontier Safeguards (EFS) platform application on Amazon Bedrock returns, the clock is running: the applicant has an hour to open a link built from the `applicationToken` in the response. The token goes after `#applicationToken=`, and the whole link counts as a secret.

```text
https://portal.anthropic.com/partner-login/aws#applicationToken=<application token>
```

A platform is a company that serves Claude to its own customers through Bedrock. The page this link opens is the Verification Portal.